**`admin`: the role behind Console Admin API credentials**

`admin` is one of five organization-level roles in a Claude Console organization, alongside `user`, `claude_code_user`, `developer`, and `billing`. For the Admin API, which manages members, workspaces, invites, and API keys programmatically, this role is the prerequisite for two actions: creating a Console Admin API key (it starts with `sk-ant-admin...`) and signing in with the `org:admin` scope to obtain an access token. The rule is specific to Claude Console organizations. Claude Enterprise organizations have a different set of roles and use an Enterprise Admin API key.